**Line-by-line reading: a Java session that starts with a GitHub repository mounted (Claude Managed Agents)**

In the Anthropic Java SDK, Claude Managed Agents calls live under the `client.beta()` namespace. The call below opens a session whose agent can reach the files of a GitHub repository. It assumes that `agent`, `environment` and `vault` already exist. Agents are persistent, so they are created once during setup and referenced by ID, never created in the request path.

```java
import com.anthropic.models.beta.sessions.BetaManagedAgentsGitHubRepositoryResourceParams;

var session = client.beta().sessions().create(SessionCreateParams.builder()
    .agent(agent.id())
    .environmentId(environment.id())
    .asyncTools(BetaManagedAgentsSessionAsyncToolsEnabledParams.builder().build())
    .addVaultId(vault.id())
    .addResource(BetaManagedAgentsGitHubRepositoryResourceParams.builder()
        .url("https://github.com/org/repo")
        .mountPath("/workspace/repo")
        .authorizationToken("ghp_your_github_token")
        .build())
    .build());
```

Five settings go onto `SessionCreateParams.builder()` before the finished object is handed to `client.beta().sessions().create(...)`:

1. `.agent(agent.id())` points at the stored agent.
2. `.environmentId(environment.id())` selects the environment.
3. `.asyncTools(...)` receives a `BetaManagedAgentsSessionAsyncToolsEnabledParams` built with no further options.
4. `.addVaultId(vault.id())` attaches a vault, the store that holds the GitHub MCP credential.
5. `.addResource(...)` mounts the repository as a session resource, which is the step that gives the session its files.

The resource has a builder of its own with three values. `url` says which repository to mount, `mountPath` says where it appears, and `authorizationToken` carries a GitHub token for that repository. Its class is imported from `com.anthropic.models.beta.sessions`.

Lines 4 and 5 each involve a secret, and the two are distinct. The credential for the GitHub MCP server comes from the vault, while the repository token is written on the resource itself. The strings `https://github.com/org/repo` and `ghp_your_github_token` are placeholders to replace with real values.